A support engineer for an online conference platform has three tickets open. One concerns confusion about authentication, another comes from attendees on weak laptops and poor connections, and the third says only that the embedded call is broken.

The `build-zoom-meeting-sdk-app` skill, the Zoom Meeting SDK reference in the Zoom plugin in Anthropic's anthropics/knowledge-work-plugins repository, gives a pointer for each. Help with OAuth or signatures is in the `zoom-oauth` skill, which covers authentication flows. Pre-join diagnostics on the web come from the `probe-sdk` skill, used before Meeting SDK init/join to gate low-readiness devices and networks. For the vague failure, the skill says to start with its 5-Minute Runbook, the file `RUNBOOK.md`, before any deep debugging.